A maintainer of internal tooling leaves her laptop open overnight so that Claude Code can finish repository chores. She would prefer that the work ran somewhere other than her own machine. Her company uses Amazon Bedrock.

Claude Code cloud sessions would be the obvious choice, but they require a Claude subscription, meaning a claude.ai sign-in, and aren't reachable from a third-party provider. The alternative is to run Claude Code through one of its CI integrations. On Amazon Bedrock, Google Cloud (Google managed), and Microsoft Foundry, she can use either GitHub Actions or GitLab CI/CD. Her repositories are on GitHub, so GitHub Actions is the natural pick.

A sister team bought Claude through AWS Marketplace and is on Claude Platform on AWS. That team can't copy her setup, because GitHub Actions isn't available on that provider. Its alternative to cloud sessions is GitLab CI/CD.